Returning from a long break, an embedded developer wants to pick up a Claude Code session from two months ago and finds its history gone. He considers copying transcripts to another folder by hand in future.

Claude Code clients keep session transcripts on the local machine, in plaintext, under `~/.claude/projects/`. They exist to enable session resumption and are stored for 30 days by default, which explains the missing session. The `cleanupPeriodDays` setting adjusts that period, so he can choose a longer one and skip the manual copies. Because the files are plaintext, a longer period leaves readable transcripts on disk for longer. One exception applies: transcripts of sessions started or most recently continued in Claude Desktop or Cowork are exempt from the limit by default.